Sometimes you want Claude Code on Amazon Bedrock to stay on its built-in default models but use another prefix, for instance so that `opus` becomes `global.anthropic.claude-opus-5-6`. Pinning doesn't fit this need, since `ANTHROPIC_DEFAULT_OPUS_MODEL='us.anthropic.claude-opus-4-8'` locks the alias to precisely that one ID. The setting that swaps only the prefix and keeps the default model is `ANTHROPIC_BEDROCK_REGION_PREFIX`, which in this case you would set to `global`.